**Q: I blocked a tool on a managed MCP server in Claude Desktop on 3P, and now users see a restart prompt. If they ignore it, can Claude keep calling the tool?**

On Claude Desktop 20.24353.0 or later, it can't. A managed server's tool that you set to `blocked` is unavailable to Claude even before the user restarts. Removing a whole server works the same way: Claude can't use it while the restart is pending. That removal protection has two exceptions. It doesn't hold when the removed server replaces web search or Web Fetch, or when you removed your last server and changed another setting at the same time.